# Moving versus adding a claude.ai chat in the Claude Desktop Code tab

Claude Desktop offers two ways to carry a claude.ai chat into Claude Code, which is the app's **Code** tab. Both are rolling out gradually, and both involve a local session.

| | Move the chat | Add the chat |
| :- | :- | :- |
| How | Right-click it in the sidebar's list of chats and select **Move to Claude Code** | Type `@` in a local session's prompt box and pick the chat |
| Destination | A new local session, if the move succeeds | The prompt of the local session you're typing in |
| Original chat | Archived | Stays where it is |

A move can be reversed. **Move back to Chat** in the session menu restores the chat, and the Code session remains afterward.

## The copy on your computer

With either method, Claude Code saves a copy of the chat on your computer. Later sessions can read it, and it can include the chat's files and tool results. The copy outlives the chat in two respects: deleting the chat leaves it in place, and a custom data retention period that your organization sets for chats doesn't apply to it.

Removing the copy means deleting the session, and deleting it on claude.ai/code too if it's listed there. Other copies may remain after that, and Anthropic also keeps a copy of the session.